# Review checklist for configurations that use `anthropic_beta_bedrock_memory`

This checklist applies to the `anthropic_beta_bedrock_memory` data source of the public-beta Anthropic Terraform provider, which reads a memory: a text document at a path in a memory store.

1. **Check assumptions about paths.** The `path` attribute is hierarchical, as in `/projects/foo/notes.md`, and always opens with `/`. Letter case matters, each path is unique within its store, and the length limit is 1,024 bytes.

2. **Check the prefix filter.** In the nested `find_one_by` attribute, `path_prefix` has to end with `/` and compares whole segments. A prefix of `/notes/` returns `/notes/todo.md` but not `/notes-archive/todo.md`, and an omitted prefix lists the whole store. Confirm that the prefix holds no secrets or personally identifiable information, because it appears in request URLs.

3. **Check the beta values.** Entries in `betas` (List of String) are extra values for the `anthropic-beta` header. They come on top of the provider's `betas` and of `managed-agents-2026-04-01`, which is always sent.

4. **Check hash comparisons.** `content_sha256` is 64 lowercase hex characters, the SHA-256 digest of the UTF-8 bytes of `content`. The server hashes without normalizing, so clients can reproduce the value locally, either to test for staleness or to supply a `content_sha256` precondition on update.

5. **Check how changes are attributed.** `created_at` and `updated_at` are RFC 3339 timestamps, the second marking the most recent change. The author of that change is the `created_by` value on the memory version that `memory_version_id` references.